Thirteen tools make up the listed toolset of one Claude marketplace plugin for reaching Meridian data. Ten of them begin with "search": search_companies, search_deals, search_document_content, search_documents, search_emails, search_interactions, search_meetings, search_notes, search_people and search_reports. The list is completed by get_report_data, list_filter_attributes and whoami. These 13 tools belong to the Meridian AI plugin.